**Which document does our compliance team treat as final on where PHI can go in Claude? And does the age of our BAA matter?**

The authoritative list is the Implementation Guide for HIPAA Entities on the Anthropic Trust Center. Once your Claude Enterprise organization has the unified HIPAA configuration applied, process protected health information (PHI) only with features marked as covered.

The version of your Business Associate Agreement (BAA) does matter, because coverage depends on it. Chat and Cowork (local mode), which is Cowork in Claude Desktop, both need a BAA accepted after December 2, 2025.